# Decision guide: 5-minute cache, 1-hour cache, or keep-alive requests on Claude Sonnet 5.5

Prompt caching on the Claude API stores a prompt prefix so that later requests read it at a lower price. An entry has a 5-minute or a 1-hour duration, and the longer one costs more to write. A third option keeps the 5-minute duration and sends keep-alive requests, small extra calls that refresh the entry during a pause. Anthropic compared all three on a 20-issue triage job, run on Claude Sonnet 5.5 through the Messages API, with keep-alive requests set to `max_tokens: 1`.

| Pause pattern | Measured cost against the 1-hour setting | Lean toward |
| --- | --- | --- |
| No pauses | 5-minute: 19% less on average | 5-minute |
| 2 minutes before every turn | 5-minute: 21% to 24% less in every run | 5-minute |
| 5% of turns paused | 5-minute: 5% more (within run-to-run variation); keep-alive: 16% less | Keep-alive |
| 10% of turns paused | 5-minute: 54% more; keep-alive: 8% less | Keep-alive or 1-hour |
| 6 minutes or more before every turn | Keep-alive: more | 1-hour |

The pauses in the 5% and 10% rows lasted 6 to 32 minutes. The first row agrees with the price list, because the 1-hour write premium predicts a gap of about 20%.

In the last row, the keep-alive penalty grows with the length of the wait. When each keep-alive session's own tokens were re-billed at 1-hour prices for comparison, keep-alive came out 7% more expensive at 6 minutes, 9% to 10% more at 20 minutes, and 66% to 73% more at 45 minutes.

Response time is a separate consideration. On Claude Sonnet 5 and Claude Opus 5, a turn that followed a pause was served at warm-cache latency under the 1-hour setting.